**Reviewing Claude's scheduled work, memory files, and network events in Slack**

An Owner who wants to check what work Claude has scheduled, which memory files exist, or which network events occurred can find all three in one place. For Claude Tag, the product that runs Claude in a team's Slack channels, that place is the **Activity** page in Claude Tag admin settings. Owners are the role it is available to. Someone looking for the text of a colleague's request to Claude will not find it there, because the page leaves out individual messages.